**Identifying which billing refusal `/v1/messages` returned**

To find out why a request billed to a customer was refused, look inside the error's `details` object. With linked billing (Claude Platform OAuth, beta), a refusal from `/v1/messages` has this shape:

```json
{"type": "error", "error": {"type": "billing_error", "message": "...", "details": {"error_code": "linked_organization_spend_limit_reached"}}}
```

Here the broad category is `billing_error`, and the precise cause, `linked_organization_spend_limit_reached`, sits at `error.details.error_code`. That field won't help for a `401` or a `503`, because those linked billing errors come without a code, and status plus `error.type` identify them. For logging, read the request's ID from the response header named `request-id`.